SpendSummary is the row object returned by List Effective Spend Limits (`GET /v1/organizations/spend_limits/effective`), a Claude API endpoint for Claude Enterprise organizations only. The response places these objects in a `data` array, alongside a `next_page` field. Every SpendSummary has nine fields: `actor`, `amount`, `auto_raise`, `currency`, `period`, `period_to_date_spend`, `scope`, `source` and `spend_limit_id`.